A valid message for opening a notification stream in the Model Context Protocol (MCP) 2026-07-28 schema needs four parts, and none may be left out. It carries the version marker `jsonrpc: "2.0"`, an `id` of type `RequestId`, the fixed method string `"subscriptions/listen"`, and `params` shaped as `SubscriptionsListenRequestParams`. A generic `JSONRPCRequest` treats `params` as optional, but here the field is overridden and required. The interface combining these parts is `SubscriptionsListenRequest`.